An accounting office has asked Ingrid for a Windows version of a document-sorting tool that she already ships to Mac users. The tool uses the TypeScript Agent SDK and is compiled into one file with `bun build --compile`. She copies her Mac import, changes the package name to the Windows one, and leaves the ending as `/claude`.

That ending is wrong for Windows. When the SDK's platform binary is embedded in a compiled executable for Windows, the binary subpath is `claude.exe`. For x64 Windows the import looks like this:

```typescript
import binPath from "@anthropic-ai/claude-agent-sdk-win32-x64/claude.exe" with { type: "file" };
import { extractFromBunfs } from "@anthropic-ai/claude-agent-sdk/extract";

const cliPath = extractFromBunfs(binPath);
```

`extractFromBunfs()` copies the embedded Claude Code binary to a real path, which Ingrid passes to `query()` through the `pathToClaudeCodeExecutable` option. Because each executable embeds one platform's binary, her `--target` must match this Windows package.